# How the k12-lesson-plan-creation Skill Builds Its Documents

`k12-lesson-plan-creation` is one of the agent skills that Anthropic includes with Claude for Teachers and publishes in the `anthropics/k12-teacher-skills` repository. It produces a lesson plan, student materials and a teacher observation template. The documents come out of Step 5, named Output, which runs in a single turn and has four parts. Part 5a reads references and writes the common JSON, 5b makes every document in that same turn, 5c closes with a satisfaction ask plus iteration options, and 5d governs revisions so that the documents stay in sync.

Part 5a fixes an order of reading. Claude is told to read `references/output.md` first and in full, since that file holds the hard requirements for the content of every document: brevity, everything matches, reading level and workload, sentence supports, and integrity. Next comes `references/lesson-json.md`, after which Claude writes one complete `lesson.json`. This file is the lesson's common baseline. Each output path makes its documents from it, and it settles what a document carries, not how a page looks.

Part 5b selects the output path. Claude checks whether its artifact tool can create an artifact from a published type and, if so, looks at the type list. When Design appears in that list, the file to read is `rendering/claude-artifact.md`. When Design is missing, or no such tool exists, the file is `rendering/docx.md`.

Two outcomes must be reported to the teacher. A lesson with no student page is announced plainly, for instance: "This lesson is oral, so there's no student handout — students will work with …". A complete failure to make the documents is also stated, and the skill forbids silently falling back to chat.